# Checklist: confirming fast mode after leaving Claude Opus 4.6

A team that sends `speed: "fast"` to Claude Opus 4.6 is not getting fast mode, the faster inference configuration of supported Claude models. Use these checks when moving such Messages API traffic to Claude Opus 5.5.

1. **Understand the starting point.** Claude Opus 4.6 has no fast mode support. With the `fast-mode-2026-02-01` beta header attached, the request still succeeds, but it is served at standard speed and `usage.speed` reads `"standard"`. Claude Models on Google Cloud (Anthropic managed) is stricter and answers with a `400` error, header or not.

2. **Pick a model that supports the feature.** Apart from that Claude Opus 4.6 case, asking for fast speed on an unsupported model produces an error.

3. **Read the speed back.** The response's `usage` object has a `speed` field whose value is `"fast"` or `"standard"`. With the Python SDK:

```python
import anthropic

client = anthropic.Anthropic()

response = client.messages.create(
    model="claude-opus-5-5",
    max_tokens=1024,
    speed="fast",
    messages=[{"role": "user", "content": "Name three sorting algorithms"}],
)

print(response.usage.speed)
```

4. **Compare it with what you expect.** On a supported model such as Claude Opus 5.5, a request that ran at fast speed reports `"fast"`. A successful response alone does not prove this, as the Claude Opus 4.6 behavior shows.

5. **Look beyond one request.** `usage.speed` describes a single response. For organization-wide fast mode usage and costs after the move, query the Usage and Cost Analytics API.